Someone who wants Claude to work directly with files on their own computer needs two things first: a paid Claude plan and the Claude desktop app. If the app is not yet on the machine, the installer is at claude.com/download. After installing, the person opens the app and signs in, which is the desktop setup for Claude Cowork, where tasks are handed off to Claude.